A reader looking for a platform's links in an alternative-investments brief has exactly one place to look: that platform's own entry above the position table, just after its read status. Links returned under `sources:` are copied there in full regardless of which status came back, and Claude does not build a standalone link list elsewhere. Disclaimers are handled in that spot too, as a link and never as text. These entries make up the Sources line defined by the /alts-brief skill of Anthropic's Claude for Financial Advisors plugin.